**Claude Desktop is telling me "Image and document previews, file attachments, the Changes pane, and your computer's plugins are off." What am I supposed to do with that?**

That notice appears in an SSH remote session when the features that depend on SFTP, the SSH file transfer service, are unavailable on the host. Read the sentence that follows it, because the second sentence identifies the fix. It contains one of four phrases: "turn on SFTP", "see why SFTP doesn't start", "let SFTP reach your home folder", or "refused the second sign-in". Each points to a different cause, so pass the exact wording to whoever manages the host. Once the problem is fixed, quit Claude Desktop, reopen it, and start a new session to get the features back.